**I sent `"drop_block"` once and it worked, but the next turn to Claude Opus 5.6 failed with a 400 again. Shouldn't the fix stick?**

It doesn't carry over. On the Claude API, `thinking.block_binding.prefix_mismatch_behavior` (added by the beta header `thinking-binding-controls-2026-08-01`) acts only on the request that carries it. The prefix check fails a thinking block when `system`, `tools`, or an earlier message changed after Claude produced it, and those blocks remain invalid on every later request that sends them for as long as the change is in place. Your next request resent them without the setting, and Claude Opus 5.6 answers that with a 400 error. To recover, include `"drop_block"` on that conversation's later requests too.